**One supported tool version is enough for a true value**

At least one supported version of a server tool is all it takes for the Anthropic Terraform provider (`anthropics/anthropic`) to mark that tool as supported for a model. A true value therefore does not promise that the model works with every version of the web search tool or the code execution tool. This rule applies to the `web_search` and `code_execution` attributes that the `anthropic_models` data source nests under `items.capabilities.server_tools`.

```
items.capabilities.server_tools.web_search.supported
items.capabilities.server_tools.code_execution.supported
```